Three days before a trade show, a two-person company that makes a grant-proposal assistant wants nonprofits to start connecting their own accounts and paying for their own Claude usage. The founders assume that going public takes one click on the morning of the show.

They are using Linked billing, part of the Claude Platform OAuth beta, in which customers link their organizations to an app and Anthropic charges them for requests billed to them. Publishing can ask for a DNS TXT record proving control of the app's domain, and a DNS change can take up to 48 hours to take effect. They should begin today: open the app's page in the Claude Console and use the **Prove your domain** step in the checklist, which sets the homepage and supplies the record early. The beta is prerelease software, and its behavior can change.